**Q: Can I pipe my API key into `ant` and also pipe a JSON request body in the same command?**

You can pipe the key, but the body can't share that stream. The `ant` CLI for the Claude API has two global flags that take a credential from standard input: `--api-key-stdin` for an API key and `--auth-token-stdin` for a bearer token. Whichever one you use reads standard input to the end, which leaves nothing for a request document. Supply the request body through flags instead:

```bash
cat key.txt | ant beta:agents create \
  --api-key-stdin \
  --name "My Agent" \
  --model '{id: claude-opus-5-6}'
```

This example creates an agent, a beta resource, with the key arriving on stdin and the body fields given as `--name` and `--model`.